Monitoring code around Claude API calls often has to say whether a failure was a rate limit or an overload. Java programs get that answer from the caught exception, as a typed value like `RATE_LIMIT_ERROR` or `OVERLOADED_ERROR`.

```java
try {
    client.messages().create(params);
} catch (AnthropicServiceException e) {
    Optional<ErrorType> type = e.errorType();
    type.ifPresent(t -> System.out.println("Failed with " + t));
}
```

The variable is declared as `Optional<ErrorType>` because the Claude Java SDK does not return a bare `ErrorType`. The exception to catch is `AnthropicServiceException`, and the method that classifies the error is `.errorType()`.